**Test plan: fixtures for a handler of Claude thinking streams**

Scope: a parser for streamed Claude Messages API responses to requests that set `thinking` to `{"type": "adaptive", "display": "summarized"}`. Adaptive thinking lets Claude determine whether to think, and the `display` value asks for a summary of the reasoning.

**Fixture 1: text only.** The stream holds no thinking block. Pass if the answer renders and nothing waits for reasoning. Under adaptive thinking this case is legitimate, because the request permits thinking and Claude makes the choice.

**Fixture 2: reasoning, then answer.** This follows a `claude-opus-5-6` response. A `thinking` block opens and closes at index 0, and only afterwards does a `text` block open and close at index 1. Pass if each block is tracked through its own `content_block_start` and `content_block_stop`.

**Fixture 3: blank opening fields.** The block begins like this:

```sse
event: content_block_start
data: {"type": "content_block_start", "index": 0, "content_block": {"type": "thinking", "thinking": "", "signature": ""}}
```

Pass if the parser treats both empty strings as starting values. It should fill `thinking` from `thinking_delta` events and take `signature` from the `signature_delta` event that comes immediately before the block stops. The API uses that signature to verify the block's integrity.

**Fixture 4: delayed summary.** Insert a pause containing `thinking_delta` events whose `thinking` string is empty, then send the summary. Claude Opus 5.6 and Claude Sonnet 5.6 behave this way, since their summary arrives after the reasoning ends. Pass if the handler neither reports a stall nor fails on the empty deltas.